**I'm new to the Anthropic Terraform provider and poking around a Bedrock agent's tool settings. Is there somewhere I can see where the web fetching tool is allowed to get its links from?**

Yes, look at `tools.agent_toolset_20260401.configs.web_fetch.url_sources` in the `anthropic_beta_bedrock_agent` data source, which represents a Managed Agents agent on Amazon Bedrock. This read-only block describes which sources contribute URLs that the web_fetch tool may fetch. It has three nested attributes: `client_tool_results` covers the results of custom tools, `server_tool_results` covers the results of the web_search and web_fetch tools, and `user_input` covers URLs in the text of user messages. The block is always in the object form, and it is null when not set, which allows every source.